**Which organizations can request a higher CVP tier**

A security team that already has defensive-level access and now needs more, for example to run authorized penetration tests, loses nothing by applying, because its current access continues during the review. Eligibility depends on how the team applied in the first place. Claude Enterprise and Claude Console organizations may request a higher tier, while Team organizations are capped at Defense Access, the lowest tier of Anthropic's Cyber Verification Program.